A raw HTTP client that prints `content_block.text` from the first event of a Claude text block will print nothing. In the Claude API's Server-Sent Events (SSE) stream, the block opens with `"content_block":{"type":"text","text":""}`, which gives the block's type and leaves the text empty. That opening event is `content_block_start`. The reply's content follows in increments shaped like `"delta":{"type":"text_delta","text":"Hello"}`, and the event that delivers each increment is `content_block_delta`.